**Do I drop the skills list after the first request?**

*My thinking: the first Claude API call loads the Agent Skill into a container, so later calls from my Go app only have to name the container. Is that how `OfContainers` works?*

Keep the list. In the Anthropic Go SDK, the `OfContainers` variant of the `Container` union loads Agent Skills through `&anthropic.ContainerParams{Skills: skills}`. A later request on that container sends the container's `ID` beside the same `Skills`, inside the same struct.

```go
next.Container = anthropic.MessageCreateParamsContainerUnion{
    OfContainers: &anthropic.ContainerParams{Skills: skills},
}
if response.Container.ID != "" {
    next.Container.OfContainers.ID = anthropic.String(response.Container.ID)
}
```

Here `next` is the follow-up `anthropic.MessageNewParams` and `response` is the earlier reply. The variant is non-beta, and skills also need a code execution tool in the request.